**Collecting an agent's replies into one Ruby string**

Building a transcript of what the agent said during a Claude Managed Agents (beta) session means picking the text replies out of a mixed event stream and passing over event types the loop has no use for. An `else` clause absorbs those. The replies come as blocks under `event.content`, each read with `block.text`, on events typed `:"agent.message"`.

```ruby
transcript = +""
stream.each do |event|
  case event.type
  in :"agent.message"
    event.content.each { |block| transcript << block.text }
  in :"session.status_terminated"
    break
  else
  end
end
```